**After I fetch a spend limit from the Claude API, how can I tell who it applies to?**

Read the `scope` field. Each spend limit caps metered spend for one scope and one period, and in the example response of the Get Spend Limit endpoint (`GET /v1/organizations/spend_limits/{spend_limit_id}`, beta organization API), `scope` is an object with its own `type` field. A limit scoped to a user appears as:

```json
{
  "scope": {
    "type": "user",
    "user_id": "user_01WxYzAbCdEfGhJkMnPqRsTu"
  }
}
```

Here `scope.type` is `"user"`, and `scope.user_id` identifies that user. Keep `scope.type` apart from the top-level `type` field of the spend limit, which is `"spend_limit"` in the same example.